The head of IT at a consultancy shares Claude Desktop administration with three colleagues. To catch risky edits, she has asked them to post in a chat channel whenever they alter where the app connects, and they keep forgetting.

The Enterprise Admin Console, which Anthropic hosts for managing Claude Desktop 3P, already sends that notice to people with the Owner role. Owners receive an email alert when a setting change affects where users' apps connect or sign in, or what can run on their devices. This includes adding, removing, or reordering permission policies, the ranked sets of settings for user groups. The email gives the identity of the administrator who made the change.

As an Owner, she hears about these edits by email and knows whom to ask.